An engineering manager, Gwen, unlinks her company's GitHub organization while reorganizing accounts and relinks it an hour later. Before the unlink, Code Review had its All repositories setting on for that organization. Now she finds the setting off, even though the link is restored.

This comes from a Code Review change in Claude Code 2.1.319. Unlinking a GitHub organization now also turns off its All repositories setting in Code Review. Relinking does not restore it: the setting stays off after the relink until someone turns it back on.

Gwen's fix is a manual step. After relinking the GitHub organization, she turns All repositories back on in Code Review. Any later unlink of that organization will turn it off again.